Someone scanning through Claude Managed Agents sessions who moved one page too far could step back as of June 30, 2026. The method was to take a cursor from the current `GET /v1/sessions` response and pass it as the `page` parameter on another call. The cursor for that direction was `prev_page`, returned beside `next_page`, and the capability was described as backward pagination.